Copying corrected code out of a chat reply and pasting it over the old file has become a daily chore for the developer of a vineyard's harvest log. She would like Claude to work on the files rather than only suggest changes.

The text editor tool on the Claude API does this: Claude requests views and edits, and her application carries them out. She declares it in the `tools` array of a Messages API request. The type for Claude 4 and later models is `text_editor_20250728`, and the tool's name is `str_replace_based_edit_tool`. In Python:

```python
client = anthropic.Anthropic()

response = client.messages.create(
    model="claude-opus-5-6",
    max_tokens=1024,
    tools=[{"type": "text_editor_20250728", "name": "str_replace_based_edit_tool"}],
    messages=[
        {"role": "user", "content": "Fix the syntax error in harvest.py."}
    ],
)
```

No input schema accompanies the entry, because the schema is built into the model.